A data scientist at an energy consultancy wants a hosted agent that can browse the web and draft briefs, with a checker added afterward. She first needs the minimum Python to get a session running.

Claude Managed Agents (beta) fits. The Claude Cookbook guide on Outcomes, the feature that adds a rubric-driven grader (May 3, 2026), used three Anthropic Python SDK calls: create an environment, create the writer agent, then open a session that references both. The session identifies the agent by ID and version.

```python
import anthropic

client = anthropic.Anthropic()
BETAS = ["managed-agents-2026-04-01"]
MODEL = "claude-sonnet-5-5"

env = client.beta.environments.create(
    name="research-brief",
    config={"type": "anthropic_cloud", "networking": {"type": "unrestricted"}},
)
writer = client.beta.agents.create(
    name="Research Analyst",
    model=MODEL,
    system="You are a research analyst. You write one-page business briefs.",
    tools=[{
        "type": "agent_toolset_20260401",
        "configs": [
            {"name": "web_search"}, {"name": "web_fetch"},
            {"name": "read"}, {"name": "write"},
        ],
    }],
    betas=BETAS,
)
session = client.beta.sessions.create(
    agent={"type": "agent", "id": writer.id, "version": writer.version},
    environment_id=env.id,
    title="Brief: EV fast-charging unit economics",
    betas=BETAS,
)
```